Workspaces are a control in the Claude Console for organizations and developers building on the Claude Platform. They separate API usage by product, team, or environment. A workspace has its own line in cost and usage reporting, as Anthropic describes in its August 2026 guide to cost visibility and control in Claude.